The owner of a gym chain has three comparisons on her list: average visit length at two branches, the share of trial members who joined under two different offers, and the same members' attendance before and after a timetable change. She assumes one method covers all three. The statistical-analysis skill in Anthropic's Data Analyst plugin matches each to a different test. To compare the means of two groups when the data is normally distributed, it recommends the independent t-test, which suits visit length if that condition holds. To compare two group proportions, such as conversion rates or other binary outcomes, it recommends the z-test for proportions, which fits joined versus did not join. For paired measurements, meaning before and after values on the same entities, it recommends the paired t-test, which fits the timetable question.